# Two administrators discuss a member who belongs to several organizations

Lena and Tom run identity tooling for two linked Claude Enterprise organizations, North and South. Their colleague Ravi has lost his phone, and Lena has just called the beta Admin API endpoint `POST /v1/organizations/users/{user_id}/sign_out` in North.

**Tom:** Ravi is the primary owner of a third organization. Did the request go through?

**Lena:** It returned 200. The primary-owner restriction looks only at his role in the organization that sends the request, and in North he isn't the primary owner.

**Tom:** So South is covered too?

**Lena:** In part. Sign-in sessions and trusted devices belong to his account. All his sessions ended on every browser and device, which includes his other organizations and any individual plan. Every browser, computer, or phone he registered as trusted for sensitive actions has to be registered again.

**Tom:** What's left?

**Lena:** OAuth tokens are the one piece limited to the calling organization. North's tokens end almost always at once and within an hour at most, whether Claude Code or a third-party app holds them, and those apps must sign in again. South's tokens still work until we send the same request in South with South's own key. His `id` is identical in every organization, so I can reuse it.

**Tom:** I have a key created for the parent organization. Would that do?

**Lena:** If it isn't bound to one organization, you'll get a 401, the same status as for a missing, invalid, or deleted key. A South key without the `write:members` scope would get a 403 instead.

**Tom:** After both requests, are all his tokens gone?

**Lena:** No. Tokens issued to his account rather than to an organization keep working, and this request can't end them.